**Tool permissions** control how Claude may use each tool of the Google Drive connector. To find them, go to your connectors at claude.ai/customize/connectors/yours and select **Google Drive**. Tools that make changes start at **Needs approval**. **Always allow** lets Claude use a tool without asking until you select **Needs approval** again, and **Blocked** turns the tool off. In the **Auto** permission mode, Claude can still use a **Needs approval** tool without asking unless an automated check flags the action as risky.